**When a client's custom tool result has no effect**

A Managed Agents server sometimes closes a custom tool call on its own, supplying an error result, and the agent continues from there. In that case the client does not run the tool, and a result it sends for the call's id changes nothing. For a tool declared under `tools.custom` in the Anthropic Terraform provider's `anthropic_beta_agent` resource, this happens when the server evaluates the tool's `permission_policy` and its decision is deny.